Runtime retrieval with citations needs a round trip: Claude asks for a search, the application runs it, and Claude then answers from the hits. In Python with the Anthropic SDK, the opening request carries the question and the search tool in `tools=[knowledge_base_tool]`. One list then grows by two entries, Claude's turn (`response.content`) and a user message with the `tool_result` of `search_result` blocks, before a second `client.messages.create` call sends it. Here `tool_result_block` is that `ToolResultBlockParam`.

```python
messages.append({"role": "assistant", "content": response.content})
messages.append({"role": "user", "content": [tool_result_block]})
final_response = client.messages.create(
    model="claude-opus-5",
    max_tokens=1024,
    messages=messages,
)
```